# Troubleshooting: I mentioned @Claude in Slack and got no answer

**Symptom.** A channel message includes `@Claude`, but Claude Tag (Claude in Slack) doesn't answer it.

**Check 1: Was the mention added in an edit?**
Edits don't trigger a response. Delete the message, then send a new one that contains `@Claude`.

**Check 2: Does the channel include guest accounts?**
By default, Claude is off wherever guests are in the channel, so a mention goes unanswered. An Owner or a Claude Tag admin can turn it on for one channel, one workspace, or all of Slack. Ask whoever runs your Claude plan.

**Check 3: Is it a Slack Connect channel?**
A Slack Connect channel is one shared with another company. Claude is off in these by default, and a mention produces neither a reply nor a notice. The setting to ask about is **How should Claude work in channels with guests**, which an Owner or a Claude Tag admin can change at the level of a channel, a workspace, or all of Slack.

**Check 4: Did Claude post a refusal message?**
Every workspace where Claude runs is connected to a Claude organization, the account a company sets up for Claude. If the channel is shared across workspaces connected to different Claude organizations, Claude won't reply there and posts a refusal instead. Slack gives you no way to see how a workspace is connected, so treat the refusal itself as the diagnosis. Move the request to a channel that belongs to a single workspace, or send Claude a DM.

You can fix checks 1 and 4 yourself by resending or moving the message. Checks 2 and 3 need an Owner or a Claude Tag admin.